Sent, the Claude marketplace plugin for SMS, WhatsApp, and RCS messaging, is listed with functions that go beyond sending messages. Its marketplace listing says that it can be used to build webhooks, to analyze deliverability of messages, and to migrate from other messaging providers. The migration runs toward Sent: the listing describes moving away from another provider, with Sent as the service then used for messaging.